After upgrading to Claude's Go SDK 2.0.0, a developer of a log-summarizing command-line tool finds that the build fails. He had prepared only for the new API version, and his tool's credits screen still lists the SDK under MIT.

Both surprises trace to the releases of October 21, 2026. The new client SDK and `ant` CLI versions sent API version `2026-10-21` by default, but they also included breaking changes that don't depend on the API version. Upgrading is therefore two pieces of work: the API migration, and the SDK and CLI changes that Anthropic documented alongside it.

The new versions were also licensed under Apache 2.0 instead of the MIT License, so the credits entry needs correcting. The same held for Python SDK 2.0.0, TypeScript SDK 1.0.0, C# SDK 13.0.0, Java SDK 3.0.0, PHP SDK 1.0.0, Ruby SDK 2.0.0, and `ant` CLI 2.0.0.